A coding tutor app lets a student work with an agent on a project, close the tab, and return the next afternoon. The developer has been starting a new session on each visit and pasting in a summary of the last one.

That workaround is unnecessary, because sessions in Claude Managed Agents (beta) persist between interactions. Store the session's ID alongside the student's project. To resume the idle session, send it an ordinary `user.message` event, the same kind that starts the agent's work. In Python:

```python
client.beta.sessions.events.send(
    session.id,
    events=[
        {
            "type": "user.message",
            "content": [
                {
                    "type": "text",
                    "text": "Now run the tests against the changes you made earlier.",
                },
            ],
        },
    ],
)
```

In production, the first argument is the stored ID of the session you want to pick up again.